**Fields of a TelemetryDestination in a listing**

A TelemetryDestination is the object found in the `data` array of the Claude API's List Telemetry Destinations response (`GET /v1/organizations/telemetry_destinations`). In the example response, a destination has `id`, `type`, `display_name`, `endpoint_url`, `header_names` (an array of strings), `state`, `traces`, `workspaces`, `delivery_health`, `created_at` and `updated_at`.

```json
{
  "id": "id",
  "created_at": "2019-12-27T18:11:19.117Z",
  "delivery_health": {
    "traces": {
      "last_error": "last_error",
      "last_error_at": "2019-12-27T18:11:19.117Z",
      "last_success_at": "2019-12-27T18:11:19.117Z"
    }
  },
  "display_name": "display_name",
  "endpoint_url": "endpoint_url",
  "header_names": ["string"],
  "state": {"type": "enabled"},
  "traces": {
    "content_mode": "metadata_only",
    "enabled": true,
    "endpoint_url": "endpoint_url",
    "max_content_bytes": 0
  },
  "type": "telemetry_destination",
  "updated_at": "2019-12-27T18:11:19.117Z",
  "workspaces": {"type": "all"}
}
```